The Bronto connector for Claude authenticates with the user's existing Bronto login. The supported login methods are OAuth, SSO and Google Social, and admins control which of them are permitted for MCP access, the access the connector relies on. Users connect the endpoint that matches their data region, which is either EU or US. Bronto is an observability data platform listed in the Claude marketplace.